When regulatory, security, or data sovereignty rules require a workload's data to remain in an organization's own data center, Anthropic directs the organization to its Anthropic account team as the first step. That conversation concerns the on-premises offering operated by AWS, Claude via AWS AI Factories, whose availability is limited to approved geographies.